# Zero Values in Anthropic Go SDK Requests

Every Go variable has a zero value, such as `0` for an `int64` or an empty string for a `string`. A client library has to decide whether such a value belongs in the outgoing request. The Anthropic Go SDK, which calls the Claude API from Go programs, settles this with the `omitzero` semantics introduced by `encoding/json` in Go 1.24. Request fields fall into three groups.

**Required primitives.** A required `int64`, `string` or similar primitive, and a required `time.Time`, carries the tag `api:"required"` and has no `omitzero`. Its zero value goes out with the request.

**Optional primitives.** Most of these use the wrapper type `param.Opt[T]`, tagged `omitzero`. You fill one with a constructor such as `anthropic.String(string)` or `anthropic.Int(int64)`. A zero appears in the request only when you put it there, as with `anthropic.Int(0)`.

**Maps, slices, string enums and structs.** These are tagged `omitzero`, with `time.Time` as the exception among structs. A zero value is dropped from the body or query, and being required does not change that. `Model` is an example of a string enum.

The illustrative types below show all three groups:

```go
p := anthropic.ExampleParams{
	ID:   "id_xxx",                // required property
	Name: anthropic.String("..."), // optional property
	Point: anthropic.Point{
		X: 0,                // required: serialized as 0
		Y: anthropic.Int(1), // optional: serialized as 1
	},
	Origin: anthropic.Origin{}, // zero struct: omitted
}
```

Here `X` is sent even though it is zero, while the empty `Origin` is not sent at all. When code needs to know whether a field tagged `omitzero` is present, `param.IsOmitted(any)` performs that check.